C# and PHP both use `BetaManagedAgentsWebFetchToolConfigParams` for the `web_fetch` entry in `configs`, the per-tool override list of the Claude Managed Agents agent toolset. To disable the tool, which fetches content from a URL, C# sets `Enabled` in an object initializer, and PHP passes a named `enabled` argument to the static `with` method.

```csharp
new BetaManagedAgentsWebFetchToolConfigParams { Enabled = false }
```

```php
BetaManagedAgentsWebFetchToolConfigParams::with(enabled: false)
```